**`inputRequests` in MCP: why a map?**

*Why keyed entries and not one object with an ID inside?*

SEP-2322, the Model Context Protocol proposal for multi round-trip requests (created 2026-02-03), debated a single object told apart by an internal field such as the elicitation ID. It chose a map for `inputRequests`, the field in which a server lists what it needs from the client. A map's structure guarantees unique keys, so SDKs and applications need no explicit checks to avoid conflicts. Here the key is `github_login`:

```json
"inputRequests": {
  "github_login": {
    "method": "elicitation/create",
    "params": {
      "mode": "form",
      "message": "Please provide your GitHub username",
      "requestedSchema": {
        "type": "object",
        "properties": {
          "name": {
            "type": "string"
          }
        },
        "required": ["name"]
      }
    }
  }
}
```